An office manager named Tomás has a dozen ideas for automation and cannot decide which to try first. His worry is that he will not be able to tell whether the result is any good.

Adam Ward, a field marketer at Anthropic, has advice for people starting with Claude Code: pick the repetitive task you spend the most hands-on time on and ask Claude to rebuild it. His reason is that you can judge the output, "because you already know what good looks like." Ward himself automated the sales updates he used to collate on Sunday evenings.

Following that advice, Tomás would list his recurring chores and find the one that takes the most hands-on time. If it is the weekly supply summary, he asks Claude to rebuild that and checks the result against the summaries he has long made by hand.